**Can an EFS organization link be removed later?**

*If we link our employees' Claude organization to the one serving our customers and change our minds, can we unlink? Would creating a fresh org instead keep it reversible?*

No on both counts. For Enterprise Frontier Safeguards (EFS, in beta), the link between your internal organization (staff use of Claude) and the organization carrying customers' traffic can't be undone. That holds whether you create the internal organization or link an existing one.

Linking also changes who can act in the Verification Portal (portal.anthropic.com). Afterward, only someone who is an admin of all the linked organizations can make changes there, so check who holds those roles first.